**Q: `NextMessage` gave me `nil` with no error in Go. Did something fail?**

Nothing failed. With the beta tool runner in the Claude API's Go SDK, a `nil` message signals that the conversation is complete, so break out of your `for` loop there. You create the runner with `NewToolRunner`, passing a slice of tools and a `BetaToolRunnerParams` that holds the request parameters and `MaxIterations`, a bound on the loop. This example uses Claude Opus 5.6 and a previously defined `getWeather` tool:

```go
runner := client.Beta.Messages.NewToolRunner(
	[]anthropic.BetaTool{getWeather},
	anthropic.BetaToolRunnerParams{
		BetaMessageNewParams: anthropic.BetaMessageNewParams{
			Model:     anthropic.ModelClaudeOpus5_6,
			MaxTokens: 1024,
			Messages: []anthropic.BetaMessageParam{
				anthropic.NewBetaUserMessage(anthropic.NewBetaTextBlock(
					"What's the weather in Chicago?",
				)),
			},
		},
		MaxIterations: 10,
	},
)

for {
	message, err := runner.NextMessage(ctx)
	if err != nil {
		log.Fatal(err)
	}
	if message == nil {
		break
	}
}
```